**Results per tool search in the Claude Agent SDK**

Tool search, the Claude Agent SDK feature that discovers tool definitions on demand, returns up to five tools per search by default, chosen as the most relevant ones. Those tools are loaded into context and remain available on later turns until the SDK compacts the messages where the agent discovered them. After that compaction, the agent runs another search when it next needs them.